**How the subprocess environment scrub detects credentials**

The subprocess environment scrub, enabled in Claude Code with `CLAUDE_CODE_SUBPROCESS_ENV_SCRUB=1`, removes credentials from the environments of subprocesses such as Bash commands and hooks. It identifies a credential in two ways: by the variable's name or by the shape of the variable's value. A secret that matches neither test stays in the subprocess environment. For that reason the scrub belongs alongside narrow permission rules as one layer of protection and should not be the only control.